Claude Meetings, Anthropic's beta that puts Claude on video calls, charges nothing for Claude's notes and transcripts on Team and Enterprise plans during the beta. Claude's answers in calls are free too, unless an answer uses a connected tool, which counts toward the plan's usage. The docs, whiteboards and other artifacts Claude makes in a call are free through February 10, 2027.